**I'm setting up terminal login for our self-hosted Claude Managed Agents server. I assume I create an app in our identity provider and hand out its client secret?**

There is no client secret to hand out. Terminal login, which lets developers sign in through your identity provider and then use the `ant` CLI as themselves, needs a native application, also called a "public" application. Register it in the identity provider with these three properties:

* It has no client secret.
* It uses the authorization code grant with PKCE.
* Its redirect URI is `http://127.0.0.1/callback`.

That redirect URI doesn't suit every provider. Microsoft Entra ID uses `http://localhost/callback`, and a provider that requires the port in the URI needs a fixed one, such as `http://127.0.0.1:8123/callback`.